**Agent responses that appear in `tool_result` events**

An administrator of Claude Desktop on third-party (3P) who has redacted model responses with `OTEL_LOG_ASSISTANT_RESPONSES` at `0` can still find an agent's final response, complete or partial, in the OpenTelemetry collector. It shows up in a `tool_result` event when two things are true. One is that `otlpContentCapture`, the list of exported content categories, includes `toolDetails`:

```json
{
  "otlpContentCapture": ["userPrompts", "toolDetails"]
}
```

The other is that the agent, foreground or background alike, returned its answer as a tool input. That is how agents behave in Auto mode, the default for new Code sessions.